A developer building a gallery view for remote choir rehearsals wants many participants on screen at once. Some tiles stay empty, and a failure callback arrives with a small number attached.

That callback in the Zoom Video SDK is `onVideoCanvasSubscribeFail`, and the number is a reason code. The Zoom plugin's Windows troubleshooting guide in Anthropic's knowledge-work-plugins repository decodes them. Code 0 is None. Code 1, HasSubscribe1080POr720P, means an HD subscription already exists. Code 2, HasSubscribeTwo720P, marks the maximum of two 720p subscriptions. Code 3, HasSubscribeExceededLimit, means too many subscriptions. Code 4, HasSubscribeTwoShare, marks the maximum of two share subscriptions. Code 5, HasSubscribeVideo1080POr720PAndOneShare, is a combined limit. Code 6, TooFrequentCall, is about timing rather than quantity, and the guide's solution is to add `Sleep(200)`.